`Ctrl+O` is a Claude Code keyboard shortcut whose role was narrowed in version 2.1.110. From that release it toggles between the normal transcript and the verbose transcript only. Focus view became a separate toggle, handled by the `/focus` command, which was new in the same version.

```
/focus
```